**Getting an integer or a string from a varying load-test argument**

When an MCP tool expects an integer that should change on every call, make the value exactly one numeric placeholder with nothing around it. The MCP Inspector then sends a number during a `--load` run. Surrounding text changes the type: the combined value goes out as a string.

```bash
mcp-inspector --cli <server> --method tools/call --tool-name lookup \
  --tool-arg id=user-{{seq}} --tool-arg page={{rand:1-50}} --load --load-requests 1000
```

Here `page` arrives as a random integer between 1 and 50, while `id` arrives as a string that differs per call.